Two bits of cleanup code sit in a piano-practice app's chat with Claude. One cuts old turns off the front of the history at an arbitrary index. The other inserts a dummy "OK" reply whenever a student sends two messages in a row, because the developer believes that roles have to take turns.

The Claude API's rules for the `messages` array point the opposite way on both. The first message must have the role `user`, so the cut has to land on a student's message and never leave an `assistant` turn at the front. Strict alternation is not required: back-to-back messages of one role are accepted, and the API combines them into a single turn. The dummy replies can be deleted, leaving valid TypeScript such as this:

```typescript
const messages: Anthropic.MessageParam[] = [
  { role: "user", content: "My left hand lags in bar 12." },
  { role: "user", content: "It gets worse at full tempo." },
];
```